Deduplication and fetching are the two habits that a Claude Managed Agents (beta) webhook handler needs, because events can repeat and can arrive out of order. Deduplicate on the top-level `event.id`, which is unique for each event rather than each delivery, and discard an ID you have already seen. Fetch the resource and take your state from it. A `.deleted` event can land before the `.archived` event for the same resource, and `session.status_idled` can land before a `session.outcome_evaluation_ended` that was produced earlier.